**The nightly job that carried no customer ID**

Garden centers subscribe to a plant-care assistant that answers shoppers by day and writes newsletter drafts at night. The chat path labels each Claude API call with the garden center it serves. The newsletter job was written separately and sends nothing of the kind.

Those nightly calls belong to no customer. With user profiles, Claude Platform's way of tying requests to end customers, attribution is decided request by request, so having registered a garden center does not cover calls that omit its ID. On the Claude API, each call made for that customer needs the `uprof_` ID in the `anthropic-user-profile-id` header. The SDKs and the CLI offer a `user_profile_id` argument, cased to suit each SDK. In Python, with `profile_id` holding the stored ID:

```python
message = client.messages.create(
    model="claude-opus-5-6",
    max_tokens=16000,
    messages=[{"role": "user", "content": "Hello"}],
    user_profile_id=profile_id,
)
```